**`body_mismatch` or `variant_fields_present`: restore or remove**

`body_mismatch` and `variant_fields_present` are reasons in `usage.fallback_credit`, the outcome of Claude's fallback credit beta, and both can be corrected while the refusal's token has time left in its 5 minutes. The first says that a field, a message or a beta isn't what the refused request had; restore it, or leave out the assistant message that was added. The second says that the fallback model doesn't accept some settings; remove the fields that `remove_to_redeem` lists.